The developer key check is a minimal Messages API request that confirms a key just issued by an LLM gateway for Claude Code works. Replace the example URL with your gateway's address and `<developer-key>` with the new key:

```bash
curl -sS -w '\n%{http_code}\n' -X POST "https://llm-gateway.example.com/v1/messages" \
  -H "Authorization: Bearer <developer-key>" \
  -H "anthropic-version: 2023-06-01" \
  -H "content-type: application/json" \
  -d '{"model": "claude-sonnet-4-6", "max_tokens": 1, "messages": [{"role": "user", "content": "."}]}'
```

Status `200` with a `content` field shows that the key reaches the gateway and the gateway forwards it. If the earlier routing test, the same request sent with a gateway key, succeeded, a `401` means the developer key is wrong or hasn't taken effect at the gateway yet.